# Troubleshooting Questions for the Graphing Skill

These answers cover the graphing skill in the claude-tag-data-viz plugin, which has Claude draw charts with matplotlib or Recharts using a kit called chartkit.

**How can Claude tell whether chartkit renders at all?**
The skill's verification step is a minimal render run through `python3 -c`. It adds the skill's scripts directory to `sys.path`, imports `chartkit as ck`, calls `ck.theme()`, draws a small sample bar chart colored `c.accent`, calls `ck.finish` and saves with `ck.save(fig, '/tmp/ck_smoke')`. Claude then confirms that a non-empty PNG exists and reads it back to see that it renders correctly.

**Why do two bars look like slabs?**
The bar width was not capped. With few categories the skill's default is to limit the width, so that two bars do not fill the canvas edge to edge. The smoke test's three bars are drawn with an explicit width:

```python
ax.bar(['A', 'B', 'C'], [10, 30, 20], color=c.accent, width=0.5)
```

**In what order should bars appear?**
Categorical bars are ranked by value unless the categories have a natural order of their own.

**Why are exact numbers hard to read?**
Axes and gridlines serve for reading trends and not exact values. When a chart has roughly a dozen bars or fewer, the skill advises labeling each bar with its value.

**What should be checked when an interactive chart has negative or log-scaled data?**
Interactive HTML charts use Recharts, whose y domains default to starting at zero. In either case the skill calls for an explicit `domain` on the YAxis.